The `diagnostics` argument of `client.beta.messages.create` turns on Claude API cache diagnostics, which reports where consecutive requests diverge, in the Python SDK. Turn 1 passes `None` to opt in. Turn 2 repeats the call with `r1.content` added as the assistant turn and `r1.id` as the response to compare against.

```python
import anthropic

client = anthropic.Anthropic()
SYSTEM = "You are an AI assistant analyzing a large document. <document>...</document>"

r1 = client.beta.messages.create(
    model="claude-opus-5-6",
    max_tokens=1024,
    cache_control={"type": "ephemeral"},
    system=SYSTEM,
    messages=[{"role": "user", "content": "Summarize section 1."}],
    diagnostics={"previous_message_id": None},
)

r2 = client.beta.messages.create(
    model="claude-opus-5-6",
    max_tokens=1024,
    cache_control={"type": "ephemeral"},
    system=SYSTEM,
    messages=[
        {"role": "user", "content": "Summarize section 1."},
        {"role": "assistant", "content": r1.content},
        {"role": "user", "content": "Now summarize section 2."},
    ],
    diagnostics={"previous_message_id": r1.id},
)
```